A logistics developer is porting a Python agent to TypeScript. The agent lets Claude enter shipment numbers into a terminal-style warehouse app and tab between fields. The Python driver has a method called `type`, and copying that name over would be wrong. In the beta computer toolset of the Claude TypeScript SDK, a subclass of `BetaAbstractComputerToolset20260801` implements the `type` tool as `type_`, with a trailing underscore. It receives a `BetaComputerTypeInput` and types `input.text`. The `key` method keeps its name, receives a `BetaComputerKeyInput`, and presses `input.text` with an optional repeat count.

```typescript
protected override async type_(
  ctx: BetaToolsetCallContext,
  input: BetaComputerTypeInput
): Promise<void> {
  await this.display.type(input.text);
}

protected override async key(
  ctx: BetaToolsetCallContext,
  input: BetaComputerKeyInput
): Promise<void> {
  await this.display.press(input.text, input.repeat ?? 1);
}
```

`this.display` is the developer's desktop wrapper. With either tool implemented, the constructor needs a `confirm` callback unless `configs` turns those tools off.